The DevExpress Office & PDF File API plugin's listing in the Claude marketplace names ten areas that its skills cover: Spreadsheet, Word Processing, legacy PDF, new PDF (CTP), Presentation, Barcode, Unit Conversion, Excel Export, Zip, and AI-Powered Extensions. PDF appears twice in that list, once as legacy PDF and once as new PDF (CTP). All ten are presented as DevExpress Office File API skills for headless .NET document automation.